Pulling a backlog, creating the sprint and assigning items call for a connected project tracker; drawing on a calendar for paid time off (PTO) and meetings in a capacity estimate calls for a connected calendar; and sharing the plan with the team calls for connected chat. These tool-dependent additions, unavailable until the tools are connected, form the mode labeled "supercharged" in the `/sprint-planning` skill, which is part of the product-management plugin in Anthropic's anthropics/knowledge-work-plugins repository.